**Who actually made Claude Design, and has that person said how they use it?**

Claude Design was built by Nate Parrott, a product designer at Anthropic. He wrote about his own use of it in an article dated July 24, 2026, titled "How the product designer who built Claude Design uses it to explore ideas before building them." At that date the product was in beta. Parrott described it as the place where he explores visual ideas, iterates on them and shares them with others while they are still early. The work he covered ranges from product prototypes to slide decks and animations.